**Making a plugin or connector for other people**

"I want to build a plugin or connector for other people" is a builder's goal, different from installing something for one's own use. The work has two parts: creating a plugin that people use inside Claude, then getting it listed in Anthropic's directory. The starting point Anthropic provides for this goal is Build for Claude.